**`null` versus `undefined` for `urlPolicy`: same thing?** *In most TypeScript libraries I treat them as interchangeable.*

Here they have opposite effects. In the browser toolset (beta) of Anthropic's TypeScript SDK, `urlPolicy: null` makes the SDK refuse every `navigate` to a URL. The Python SDK does the same for `url_policy=None`. A `null` or `None` read from your configuration therefore can't leave URLs unchecked by accident.

`undefined` leaves the option unset, exactly as if you hadn't passed it, and then the SDK checks no URL.

```typescript
new MyBrowser(backend, { urlPolicy: null });      // refuses every navigate to a URL
new MyBrowser(backend, { urlPolicy: undefined }); // unset: no URL is checked
```

`MyBrowser` is your driver class extending `BetaAbstractBrowserToolset20260801`, and `backend` operates the browser.